A nightly job at a resale marketplace counts user profiles that Anthropic has restricted or banned. The count looks too low. The loop stops as soon as a response holds fewer profiles than it asked for, treating a short page as the last one.

That stopping rule is wrong for this Claude API request. When you list user profiles with the `enforcement_status[]` filter, such as `enforcement_status[]=restricted` and `enforcement_status[]=banned`, a response might return fewer profiles than `limit` before the list ends. It might even return none.

The signal to use is `next_page`. Keep requesting pages while it has a value, including after an empty response, and stop only when `next_page` is `null`. The same loop applies when looking for enforcement actions that opened before an organization webhook endpoint (beta) was registered.